Owen freelances for several clients and changes languages almost weekly: a Rails site one month, a Go service the next, a React front end after that. He wants to know whether one documentation connection for Claude would cover such a mixed stack.

The Claude marketplace listing for the Dash plugin addresses this. Dash is the macOS API documentation browser, and the plugin gives Claude access to a user's Dash documentation library. According to the listing, Dash supports 200+ docsets, meaning documentation sets. The ones it names are Swift, Python, JavaScript, TypeScript, React, Node.js, Ruby, Go, Rust, Java, C++, Django, Ruby on Rails, PostgreSQL and Docker, followed by "and many more." Ruby on Rails, Go and React are all on that list. To see which docsets are installed in his own Dash, Owen can have Claude use the plugin's `list_installed_docsets` tool.